A university IT team hosts several Model Context Protocol (MCP) servers under one hostname, each at its own path. Kwame, who writes the HTTP client that staff will use, is unsure whether to name only the host or the full address when he requests a token.

The value he needs is the canonical URI. The MCP authorization specification (version 2026-07-28) defines an MCP server's canonical URI as the resource identifier specified in RFC 8707 Section 2, and it aligns with the `resource` parameter in RFC 9728 (OAuth 2.0 Protected Resource Metadata). Clients put it in the `resource` parameter of authorization requests and token requests.

MCP clients SHOULD provide the most specific URI they can for the server they intend to access. Because the path is what identifies each individual server here, Kwame sends a value like `https://mcp.example.com/server/mcp` and not just `https://mcp.example.com`.